A security officer at a government agency is working through the checklist for Red Team Access in Anthropic's Cyber Verification Program. Her agency's device controls, staff screening, and incident handling are already assessed every year, and she would rather not prove them again item by item.

The program has a provision for government entities. A FISMA Authority to Operate with an annual independent Inspector General assessment against NIST SP 800-53, or an equivalent national scheme, satisfies three Red Team Access requirements: Managed Devices, Background Checks, and Incident Procedure. If her agency holds such an authorization with that annual assessment, those three items are met.

All other requirements continue to apply. The agency still has to observe, for example, the 25 Approved User limit, revocation within 24 hours, and the network egress allow-list.